The `zoom-meeting-sdk-android` skill in the partner-built Zoom plugin for Claude (repository `anthropics/knowledge-work-plugins`) names two Zoom web resources among its key sources for Android work:

- Zoom Meeting SDK for Android docs: https://developers.zoom.us/docs/meeting-sdk/android/
- API reference: https://marketplacefront.zoom.us/sdk/meeting/android/index.html

A third entry in the same list points inside the plugin, to a broader guide at `../SKILL.md`, one folder above the Android skill.